Devon, who supports technology for a law school's clinics, gets a question from a supervising attorney: how does the drafting tool know which court the clinic practices in, and where do a client's details come from?

The answer lies in two separate inputs. The draft skill of the legal-clinic plugin, in Anthropic's claude-for-legal repository, tells Claude to load the clinic's configuration file:

```
~/.claude/plugins/config/claude-for-legal/legal-clinic/CLAUDE.md
```

That file supplies the clinic's practice areas, its practice-area templates, its supervision style and its jurisdiction. Jurisdiction here means the state, the local court and any local rules that have been ingested.

The client's facts come from elsewhere. The skill tells Claude to take them from the case notes or the intake summary. Devon can tell the attorney that court and format settings come from the configuration file, while facts come from the case's own notes.